Slack group direct messages are hard to tell from channels in the Claude Tag API, a beta for Claude Enterprise organizations only. Their Slack IDs share the channel format, and the object that the API returns has no field flagging the difference. After Claude is used in one, it's set up the way a channel is: it receives an ID, shows up in lists, and can be read. The identifying signal is the error message returned when a change to it is rejected.